Sessions, a page in the Claude Console located at `platform.claude.com/sessions`, lists each Claude Managed Agents (beta) session in the workspace. For every session it gives six details: status, agent, token usage, cost, creator, and creation time. Select an entry and the session viewer opens, showing what the agent did in that session. Only Developers and Admins have access to the viewer.